**Q: Reviewing a pull request: it changes the model through `agent_with_overrides` in Claude Managed Agents and touches nothing else. Any side effects I should flag?**

Flag two. `agent_with_overrides` is the form of the `agent` parameter that changes an agent's configuration for one session, and a `model` override swaps out the agent's whole `model` object, including the settings stored beside the model ID.

First, the agent's `effort` is not carried over. With no `effort` in the override, the session runs at the default effort level of the model it names. Second, the agent's `inference_geo` pin is cleared when the override omits it, and the session follows the workspace's default inference geo.

If the author wants either setting kept, ask them to restate `effort` and `inference_geo` inside the override's `model` object.